Fine-grained tool streaming is eligible for HIPAA readiness on Claude Platform, and its HIPAA status is listed as Eligible. The feature delivers a tool's input to the client as Claude generates it, with no server-side buffering or JSON validation. Its HIPAA eligibility applies to `/v1/messages`, the endpoint of the Messages API through which the feature is used.